**Our C# worker kills any job after five minutes. Will a Claude Managed Agents dream over a big batch of sessions fit in that?**

Don't count on it. A dream, the research-preview job that mines past session transcripts to reorganize a memory store, typically needs anywhere from minutes to a few hours. The number of input transcripts drives the duration, so a large batch is the case likely to outlast your window.

Since the dream runs asynchronously, keep its ID and poll it instead of holding the worker open. During the `running` state, the `usage` field updates as work progresses, which gives you something to watch. In the C# and Go SDKs that field is spelled `Usage`.